**Q: I'm new to building Zoom meetings into an Android app, and I'm curious what other developers tend to get stuck on. Does the Zoom plugin for Claude say anything about that?**

It does. The Zoom plugin in Anthropic's `knowledge-work-plugins` repository has an Android Meeting SDK reference, `skills/meeting-sdk/references/android.md`, with a list headed "Common Forum Questions". Three appear there:

- "How do I integrate the SDK with Gradle and resolve dependency conflicts?"
- "How do I implement custom UI (vs default UI)?"
- "How do I get audio/video/raw data access?"

So the recurring topics it names are build setup with Gradle, the choice between a custom interface and the default one, and access to audio, video or raw data.